Events that the server has not yet processed are mostly accepted by the TypeScript reference custom tool loop for Claude Managed Agents (beta), although their IDs stay unrecorded. Approvals are the exception. A queued approval may still be dropped by the server, so the loop returns without acting on it:

```typescript
} else if (event.type === "user.tool_confirmation") {
  // This confirmation is only queued, and the server can still drop it.
  return;
}
```

This branch is reached when `event.processed_at` is unset. It lives in `track(event)`, which also skips events lacking an `id` and IDs already in the `seen` set.